# Timeline: Computer Use on Claude Team and Enterprise Plans

Computer use, on Claude Team and Enterprise plans, is a beta feature in which Claude takes screenshots and works inside apps on a member's computer. It covers the apps that each member approves in Claude Desktop on Mac or Windows, once the organization has turned the feature on. One entry in Anthropic's Claude changelog records two dates for it.

**November 20, 2026: the beta is announced.** The entry, titled "Computer use in beta for Team and Enterprise," said that the feature was rolling out gradually to the two plans. It stays off until an Owner or Primary Owner, the two roles that control it, turns it on for the organization.

At this point the feature had one home. It worked in the new Claude experience, meaning where "Chat and Cowork unified" is turned on. Two places were named as excluded:

- Claude Code
- tasks started with the separate "Cowork" option

**December 10: Claude Code is added.** An update appended to the same entry said that computer use now also works in Claude Code. The platforms differ by how Claude Code is opened. In the Code tab of Claude Desktop, computer use works on both Mac and Windows. In the terminal, the update names Mac only.

Read together, the two dates show that the November exclusion of Claude Code was changed by the December 10 update. That update speaks only of Claude Code and does not mention tasks started with the separate "Cowork" option.